**Three mistaken assumptions about prompting Claude, corrected**

**Assumption: "Claude will work out that I want the deluxe version."** With current Claude models, including Claude 4.6 and later models and Claude Haiku 4.5, a vague prompt is not a dependable way to get more than the task strictly needs. The additional scope has to be requested explicitly. The bare instruction "Create an analytics dashboard" is less effective than the same instruction followed by these two sentences:

```text
Include as many relevant features and interactions as possible. Go beyond the basics to create a fully-featured implementation.
```

**Assumption: "Claude Mythos models have no model-specific prompting advice."** They do have it, under the Claude Fable name. The pairing goes by version number: the Claude Fable 5 guide applies to Claude Mythos 5, the Claude Fable 5.1 guide applies to Claude Mythos 5.1, and the Claude Fable 5.2 guide applies to Claude Mythos 5.2.

**Assumption: "Reading about effort once is enough for every model."** Effort is treated as a model-specific matter in almost all of the Claude prompting guides. Among the Fable models, the Claude Fable 5 and Claude Fable 5.1 guides discuss effort levels, and the Claude Fable 5.2 guide discusses effort calibration. Among the Sonnet models, the topic is effort and thinking-depth calibration for Claude Sonnet 5, effort calibration for Claude Sonnet 5.5, and effort for Claude Sonnet 5.6. Among the Opus models, it is effort and thinking-depth calibration for Claude Opus 4.8, effort calibration for Claude Opus 5.5, and effort for Claude Opus 5.6. The Claude Haiku 5.5 guide covers effort levels as a difference from Claude Haiku 4.5.